**Helping Claude pace itself on long agentic work**

On a lengthy agentic task, a developer may want Claude to manage its own token use across the whole loop, from start to finish. Claude Platform supports this by letting the developer give the model an advisory token figure that covers the entire agentic loop, which the model can use to regulate itself. The feature that provides this is called task budgets.